**Why the Configuration Interaction Audit looks at combinations**

The Claude Security plugin for Claude Code includes a skill called attack-surface-analysis, organized as a pipeline of stages. Stage 3 is the Configuration Interaction Audit. Its subject is the target program's runtime configuration, meaning the options set in a config file or on the command line, and its purpose is to find dangerous combinations of those options. The stage is not a bug hunt. An individual vulnerability that Claude notices along the way is treated as a byproduct, not as the goal.

The audit rests on an argument about responsibility. When one option is set wrongly, the operator has made an error. When two options are each reasonable alone but together silently switch off enforcement, the defect belongs to the product, since "no operator can be expected to know the cross-product of every option against every other."

This reasoning determines what counts as a finding: only joint effects that the developer did not intend. A typical case is two enabled features where something about one makes the other unusable while its code stays reachable, or implicitly disables a security-sensitive part of it. A self-describing disable switch holds no interest, whether alone or combined with anything else, because its effect is the documented intent.

A cross-product too large for operators is also too large to search blindly. Over N options the combination space is exponential, so Claude is told never to enumerate option tuples. Candidates come from the code: from the guard conditions at security enforcement points, the locations where a check actually executes, and from the places where option values meet. The work then grows linearly with enforcement points and code connections instead of exponentially with the number of options.